Google Drive, Brex, and Slack are the connectors used for vendor negotiation prep in Claude Cowork. Google Drive pulls the signed agreement, the renewal PDF, and the comparable quotes from the procurement folder. Brex pulls current spend with the vendor, so the negotiation opens with the real number rather than list price. Slack is optional and pulls stakeholder asks and pain points from the vendor channel, so the brief covers what the business actually wants.